**Connect token: when the old one may be revoked**

A connect token is the credential that the tunnel client in a Claude Enterprise MCP tunnel stack reads at startup. During a replacement, the old token stays active until no install of the stack uses it. The order matters because revocation disconnects any install still running on that token. An organization with one Helm install and one Docker Compose install on the same token switches both to the new token, and only then asks the Owner to revoke the old one. A leaked token is a different case, handled by the leaked-credential response.